RIA Sign, the Claude marketplace plugin for electronic signing, delivers each signature request to the signer on WhatsApp. The signer then has two ways to sign: inside a native WhatsApp Flow, or on a mobile web page. Neither route requires the signer to install an app or to have an account.